The `web_search` entry of a Claude Managed Agents toolset is one object in the `configs` array of `agent_toolset_20260401`. It carries `type` and `name`, both set to `web_search`, an `enabled` flag, and optional settings. The version below permits two hosts through `allowed_domains` and gives an approximate location through `user_location`:

```json
{
  "type": "web_search",
  "name": "web_search",
  "enabled": true,
  "allowed_domains": ["docs.example.com", "arxiv.org"],
  "user_location": { "type": "approximate", "country": "US", "timezone": "America/Los_Angeles" }
}
```

`blocked_domains` cannot be added to this entry while `allowed_domains` is present.